**Moving an async tool conversation into a batch**

Answering a slow tool call right away and sending its output later is possible with async tools on the Claude Messages API, but that pattern doesn't carry over to batch processing. Code that builds tool results for both paths has to leave one field out of batch requests, even when its value is only `completed` or `failed`. That field is `status`, which a `tool_result` block in a batch can't have at all. The block below is valid only outside batch processing:

```json
{ "type": "tool_result", "tool_use_id": "toolu_01", "status": "running", "content": "Still running." }
```